**Investigation notes: the unedited replay lost its thinking**

*Setup.* A team with a chat product on Claude Sonnet 5.5 wanted to count how many conversations lose reasoning under preserved thinking, the Claude API feature that ties each `thinking` block to the exact history that produced it. No such count can be trusted until the API has been seen reporting a conversation broken on purpose, so they began with the self-test of the Python probe `drop_block_probe.py`. It mints a thinking block in a one-turn conversation, sends it back untouched as turn two, and sends it again after changing the first user message.

*Expected.* The untouched replay returns `input_transformations: []`. The altered replay returns a single `{"type": "thinking_dropped", ...}` entry whose `reason` is `"prefix_binding_mismatch"`.

*Observed.* Both replays reported a drop.

*Interpretation.* A drop on the honest replay is a stop signal. Some component in the probe's path, such as a proxy, an SDK middleware or a serializer, is already rewriting the history. The team logged this as their first prefix-break finding and saved both responses for the report.

*Next steps.* Evidence about history edits comes from three places. The API's own diagnosis is the strongest, a diff of consecutive request bodies is second, and reading the harness code is third. The team still scheduled the diff and the code read ahead of any further replays, since replays cost money and those two activities show where to aim them. They will return to both later: once the API names the shape of an edit, the diff and the code are what narrow it to one line.